A couple dozen, maybe 50-plus, architectural principles went into markdown files in a GitHub repository so that they could be referenced while a coding agent worked. The author was a tech lead at DoorDash, recording the principles he cared about for one codebase. Co-founder Andy Fang cited the case to Boris Cherny, creator of Claude Code, as one of the company's successful examples of a broader lesson: upfront work to make a codebase agent friendly is worth doing.